# Before and After BannerWise: Three Comparisons at Banner Health

Banner Health, a nonprofit health system, built an enterprise AI platform called BannerWise on Claude Sonnet 4.5. Anthropic's case study of Banner supports three comparisons.

| Area | Before | With BannerWise |
|---|---|---|
| Oncology chart preparation | After-hours labor | An efficient in-clinic process |
| Readying a new medical scribe | Months of physician coaching and on-the-job learning | A couple of days, according to Dr. Gary Walker |
| Applying the tool to a new application | Weeks | Hours, as a design aim |

**Chart preparation.** Banner physicians were spending two to three additional hours each night on chart preparation and intake after seeing patients all day, and a fifth of hematology oncology physicians' documentation time occurred between 6 PM and 6 AM. The case study says this burden was causing burnout. BannerWise now reviews incoming records, including PDFs from referring clinics and notes from Banner's own system, and summarizes a patient's oncology journey, treatment history and current status for physicians and scribes.

**Scribe training.** Medical scribes are among the staff who do chart preparation. Walker, Chief of the Division of Radiation Oncology at Banner MD Anderson Cancer Center, said: "We can literally take a new scribe with very little training, and within a couple days they're producing a product that is better than our previous scribes would produce even after months or years of being a scribe."

**New applications.** Monthly releases have added Bedrock Knowledge Bases, document upload, a prompt library and a prompt improver. These features were designed to let users apply BannerWise to new applications in hours rather than weeks, which describes their purpose and is not a measurement.